**When waiting will not help**

Farah answers tickets for a marketing-copy tool that runs on the Claude API. A user asks how long he must wait, or what he can submit, to get service back. She looks at his user profile, the API's record of that end user, and finds this entry in `enforcement_actions`:

```json
{
  "type": "ban",
  "id": "...",
  "action": null,
  "expires_at": null,
  "opened_at": "2026-10-03T08:00:00Z",
  "reason": "fraud_or_abuse"
}
```

An enforcement action of type `ban` means Anthropic has stopped serving the end user where the ban applies and does not plan to serve them there again. Its `action` is always `null` because the end user cannot clear a ban. Its `expires_at` is always `null` because a ban has no end date. Farah has no date or next step to offer. `enforcement_actions` is absent under the `user-profiles-2026-09-04` and earlier beta headers.